**Which Claude model to try first for high-volume, checkable work**

When a Claude Platform workload runs at high volume and produces outputs that can be checked, the recommended first candidate is Claude Haiku 5.5. It has the lowest cost and capability among the four newest models that Anthropic's cost measurements cover. One step above it is Claude Sonnet 5.5, followed by Claude Opus 5.5, and the highest in cost and capability is the frontier model, Claude Fable 5.2.